**Every new message hits the first model, gets refused, then falls back again. Can I skip that round trip?**

*Claude TypeScript SDK with `betaRefusalFallbackMiddleware()`. The retry works, but each turn repeats it.*

You need a state object. The client-side refusal fallback middleware (beta) retries a refused request on the models in your fallback list, and `BetaFallbackState` records the position of the list entry that took over. Any request that shares the state starts at that entry. In TypeScript, create it with `new BetaFallbackState()` and hand it over in the `fallbackState` request option.

What you're seeing is the stateless behavior: each request begins at the model you asked for. Check your logs as well, since every SDK with the middleware logs one warning about the missing state, apart from Go.